**Memory is tight in the process that streams our Claude responses. Does it matter which streaming call I pick in the TypeScript SDK?**

It does. The Anthropic TypeScript SDK offers two streaming calls, and they differ in what they keep. `client.messages.create({ ..., stream: true })` returns nothing but an async iterable of the stream's events. It doesn't assemble a final message object, which is why it uses less memory.

`client.messages.stream(...)` is the convenience option. It adds helpers, including event handlers such as `.on("text", ...)` and accumulation, so that `finalMessage()` can give you the complete message.

For a memory-constrained process that handles each event and moves on, use `create` with `stream: true`. Pick `stream(...)` where your code needs callbacks or the finished message.